A logistics coordinator named Tomás tags Claude in a Slack channel that his company shares with a freight carrier, and Claude does not answer there. He wonders whether something is broken, or whether a colleague has to flip a switch.

The likely explanation is a default setting. His channel is a Slack Connect channel, meaning one shared with another organization, and in Claude Tag, answering in such channels is off by default. The support arrived in beta on October 14, 2026. Two roles can let Claude answer in Slack Connect channels: an Owner or a Claude Tag admin. If Tomás holds neither role, his next step is to ask someone in his organization who does to allow Claude to answer there.